**Incident note: “already managed under another Verification Portal profile”**

*Context.* Our team linked an AWS account in the Verification Portal, which handles linked cloud accounts (AWS accounts, Google Cloud projects, and Azure subscriptions).

*What happened.* Mei clicked **Refresh** on the account, and the Claude Platform organization wasn't linked. The portal displayed “The Claude Platform organization on this account is already managed under another Verification Portal profile”.

*Options for this message.* There are two:

1. Sign in as an admin of the Claude Platform organization that the message refers to.
2. Contact Anthropic support instead.

*What we did.* Mei asked around for an admin of that organization and found nobody on our team, which ruled out the first option. She took the second and reached Anthropic support through https://support.claude.com/en/articles/9015913-how-to-get-support.

*What the request needed.* Her first draft said only that **Refresh** had failed. A request for help with a linked cloud account should carry the organization's name, the account's ID, and the exact message that appeared, so she added all three and pasted in the portal's full sentence.

*Notes for next time.*

- On seeing this message, check first whether anyone can sign in as an admin of the Claude Platform organization.
- If nobody can, go to Anthropic support with the name, the ID, and the message.
- For further help with a linked cloud account in general, the Anthropic account team is also a valid contact, and support is the alternative to it. The same three details belong in a request to either one.